Marta runs sales for a small staffing software firm. She has noticed that companies adding headcount tend to take her calls, and she wants a way to find those companies, fill in contact details and see her outreach before anything goes out.

The Claude marketplace lists a plugin called Enginy at claude.com/marketplace/plugins/enginy. According to its listing, Enginy finds B2B (business-to-business) prospects by hiring signals, enriches contacts and previews personalized campaigns. Those three claims line up with the three parts of Marta's problem: hiring signals point to the companies she cares about, enrichment adds to the contact records, and the preview lets her read a personalized campaign first.

To get it, she opens the Enginy page in the marketplace and selects "Add to Claude", which opens in a new tab.